**Q: I'm partway through the guided setup for the Sentry triage quickstart and Claude says the `sentry` server is unauthenticated. What is that server for, and how do I fix it?**

The `sentry` server belongs to Sentry's Agent Plugin for Claude Code, which `start.sh` installs for the Sentry triage quickstart (`managed-agents/sentry` in anthropics/claude-quickstarts). The plugin gives the setup conversation an authenticated Sentry MCP connection. With it, Claude can list your Sentry organizations and projects and confirm the triage target with you instead of guessing. To fix the unauthenticated status, run this inside Claude Code and sign in:

```
/mcp
```

That sign-in is the first of two browser authorizations in the guided setup; the second opens during `./agents/setup.sh`.